**Q: I heard Anthropic wrote up how Brex uses Claude Code. Who did they actually talk to, and did it come with any numbers?**

Anthropic's article "How Brex improves code quality and productivity with Claude Code," dated October 30, 2025, is based on conversations with three employees of Brex, the intelligent finance platform. They are Hércules Gimenes, Software Engineering Lead on the Product AI team; Sumeet Marwaha, Head of Data & Analytics; and Andy Reed, Senior Content Designer. On numbers, Brex teams reported 3-4x productivity improvements with Claude Code, Anthropic's agentic coding solution. That figure applies to specific tasks, and it comes from the teams' own reports.